Priya, a backend engineer, finished her exercises at an agent-building workshop forty minutes before everyone else. She wanted to keep going with something of her own, perhaps an agent that sorts her team's bug reports, but she did not know where in the code to begin.

The `anthropics/agent-sdk-workshop` repository has a place for her: the `extend/` directory. It holds recipes for extending the repo with your own components, and it is meant for two groups, people who finish the workshop early and people who want to keep building after it ends. The recipes cover adding a tool, adding a sub-agent, creating a new breakout exercise, connecting a real API, and getting JSON output. One more collects ideas for what to build. Priya opens `extend/`, picks the recipe that matches her goal, and starts from there.